With `read:org_audit`, an Enterprise Admin API key that reaches all linked organizations under a Claude Enterprise parent organization gets two kinds of cross-organization reads. It can read the Compliance API of each linked organization, and it can read the Plugins API of those linked organizations that have access to the Plugins API. A new key with this scope, by contrast, reaches only the organization it's created in.